**The viability check for a Claude Managed Agents config**

A viability check walks through the job clause by clause before the config is used. It confirms five things:

- Every action maps to an enabled tool or MCP server. Looking something up online, for example, needs `web_search` / `web_fetch` set to `enabled: true`.
- Each MCP server and repository mount has its credential.
- All external hosts are reachable under the environment's networking choice.
- Any file, repo or dataset that the job references is mounted.
- "Done" is checkable.

Resolve any gap before running a Claude Managed Agents session.